# How to test an iOS app in Claude Code Desktop when strict sandbox mode is on

The iOS Simulator pane, a public beta feature of Claude Code Desktop on macOS, shows your app running in Apple's simulator beside the conversation. Claude drives it with simulator tools. When Bash sandboxing and strict sandbox mode are both on in your user, project, or local settings, those tools refuse three actions: building the app, running it, and opening a URL on the device. Each of these would execute on your Mac outside the sandbox, so strict mode blocks them.

## Option A: leave strict mode on

1. Launch your app on a simulator from Xcode yourself.
2. Ask Claude to work on that simulator by tapping, typing, and taking screenshots.

You handle builds and launches, and Claude handles the interaction.

## Option B: turn strict mode off

1. In the desktop app, open **Settings > Code** or **Settings > Claude Code**, whichever one you see.
2. Switch off the **Strict sandbox mode** toggle.
3. Check your user, project, and local settings files. In any that still sets it, delete this entry from the `sandbox` object:

```json
"allowUnsandboxedCommands": false
```

Claude can then build and run the app.

## What Option B changes beyond the simulator

* With strict mode off, Claude may also retry shell commands outside the sandbox.
* The toggle changes your user settings, so it affects all of your projects, not only the open one.
* If you remove the entry from `.claude/settings.json` and commit that edit, your teammates get the change too.